Deniz, a freelance developer, keeps a written inventory of the tools in his working setup, noting for each one what it contains and where it runs. He is about to add a way for Claude to work with his IONOS CLOUD account, and he needs those two details before he fills in the new row.

The tool in question is IONOS Cloud MCP, a plugin in the Claude marketplace for inspecting and managing IONOS CLOUD infrastructure via MCP. Its marketplace page has a part headed "What's included", which shows an item named IONOS Cloud. That item is labeled "Connector" and marked "Runs on your computer".

His entry can therefore record three things: the plugin is IONOS Cloud MCP, it includes the IONOS Cloud connector, and that connector runs on the user's computer, which in this case is Deniz's own machine.